Each month a comic shop's agent reads the distributor catalogue and writes text order suggestions. The shop's TypeScript backend loops over the session's files and stumbles on the catalogue itself, which it never meant to fetch.

In Claude Managed Agents (beta), a session-scoped Files API listing contains the mounted input files alongside the agent's outputs from `/mnt/session/outputs/`. Every entry carries `id`, `filename`, `size_bytes` and `downloadable`, and entries where `downloadable` is false should be skipped. Run this after the turn completes:

```ts
for await (const f of client.beta.files.list({
  scope_id: session.id,
  betas: ["managed-agents-2026-04-01"],
})) {
  if (!f.downloadable) continue;
  console.log(f.filename, f.size_bytes);
  const resp = await client.beta.files.download(f.id);
  const text = await resp.text();
}
```

Typing for `scope_id` needs `@anthropic-ai/sdk` 0.88.0 or later. Outputs can take about 1-3 seconds to be indexed, so an empty result deserves a retry or two.